A prefetch added to a Claude API application to save time can end up delaying the first token, and only a measurement will expose that. The same goes for a smaller model that turns out to finish later. Arithmetic on calls, time to first token, output tokens, output speed and time outside the model is useful for choosing the sequence of experiments, while the verdict comes from timing them. That limit exists because the task-time equation is only first-order.